Buttons, forms and dropdowns in a Zoom Team Chat message are available through just one of Zoom's two chat APIs, the bot-level Chatbot API. An approval message with Approve and Reject buttons therefore has to come from a bot, since the user-level Team Chat API has no support for interactive components. The Zoom plugin's team-chat API Selection Guide, in the anthropics/knowledge-work-plugins repository, makes this point to correct the belief that the Team Chat API is able to send buttons.